After a colleague shares a plugin in Claude, the recipient needs to know where to look for it. Plugins received this way, on a Team or Enterprise plan, are listed on the Plugins page in Claude. They are grouped there under the heading "Shared with you".